**`create_host_path: false` and `read_only: true` on MCP tunnel file mounts**

`bind: {create_host_path: false}` and `read_only: true` are part of every file mount for `mcp-proxy` and `tunnel-client` in the reference Compose file of a Claude Enterprise MCP tunnel. The client has two such mounts, one for its config and one for the connect token:

```yaml
    command: ["connect", "--config=/etc/tunnel-client/config.yaml"]
    volumes:
      - {type: bind, source: ./config/tunnel-client.yaml, target: /etc/tunnel-client/config.yaml, read_only: true, bind: {create_host_path: false}}
      - {type: bind, source: ./data/connect-token, target: /etc/tunnel-client/connect-token, read_only: true, bind: {create_host_path: false}}
```

The first target matches the path in the `--config` flag.